Enrolling contacts in an outreach sequence can take a single request in Claude Code or Cowork. Four steps happen on Apollo's side: the contacts are found, enriched, deduplicated and then loaded in bulk into the user's sequence. A full enrollment summary is provided before the enrollment and again after it. The Apollo plugin calls this skill one-shot sequence loading.